Dana owns a barbershop with four chairs, and she is tired of flipping between screens to find out who is cutting whose hair and when. She would rather ask in a chat and get the day laid out for her. Beauty Salon CRM by MakeBox, a plugin in the Claude marketplace, is made for hair, nail, lash and barber salons that run their CRM (the system holding client records and appointments) from the chat. With it, a salon can see the day by stylist, find free times, and book and move visits. It also covers following up missed visits, writing to clients who are due, asking for honest reviews and planning posts. Dana adds it from its marketplace page with the "Add to Claude" button, and it then works through a CRM connected via MakeBox.